**MCP Registry Working Group leadership change, 2026-07-30**

The MCP Registry Working Group, which builds and maintains the official registry of publicly available Model Context Protocol (MCP) servers, changed its leadership on 2026-07-30. On that date Tadas Antanavicius (@tadasant on GitHub) stepped down as Lead, and Radoslav Dimitrov (@rdimitrov) became the sole Lead. Antanavicius did not leave the group and remained a WG Member. The change was recorded in the changelog of the group's charter.